When the `ant` CLI (1.42.0 or later) is configured for Claude Platform on AWS yet uses another credential, something with higher precedence is present. Drop `--profile` from the command and keep federation variables out of the environment. `ANTHROPIC_GOOGLE_CLOUD_LOCATION`, `ANTHROPIC_GOOGLE_CLOUD_PROJECT` and `ANTHROPIC_GOOGLE_CLOUD_WORKSPACE_ID` must not be set, and `ANTHROPIC_PROFILE`, `ANTHROPIC_AUTH_TOKEN` and `ANTHROPIC_API_KEY` need unsetting. The command that confirms AWS has become the active credential is `ant auth status`.